**How to make a scanned PDF searchable with GetSearchablePDF**

GetSearchablePDF is a connector listed in the Claude marketplace. It turns scanned PDFs into searchable PDFs within the chat. The method is to add a text layer to the file, so that the words on a scanned page can be searched, selected and copied. Images in PNG and JPEG format can receive a text layer as well.

The steps are as follows.

1. Add the connector from its marketplace listing, which carries an "Add to Claude" button.
2. Attach the PDF to the conversation.
3. Ask Claude to make the file searchable.
4. Watch the panel that appears in the conversation, which shows progress.
5. Use the Download button that the panel then shows for each file.

GetSearchablePDF takes up to 10 files at a time, and each one gets its own Download button. A person holding eight scans is within that limit, while a person holding twelve is two over it.

Timing matters at the last step. The GetSearchablePDF listing states that files and their searchable versions are deleted after 60 minutes. That deletion covers the finished output as well as the original upload, so the searchable copy should be downloaded before it is deleted. The same listing says that neither the files nor their searchable versions are ever used for training.